**`oidc.extra_auth_params` and `oidc.scopes` with Google Workspace**

`extra_auth_params` and `scopes` in the `oidc` block of Claude apps gateway's `gateway.yaml` are the settings that yield refresh tokens when Google Workspace is the identity provider. They are set this way because Google ignores the `offline_access` scope. The OpenID Connect (OIDC) configuration in the Google Cloud example reads:

```yaml
oidc:
  issuer: https://accounts.google.com
  client_id: <your-oauth-client-id>
  client_secret: ${OIDC_CLIENT_SECRET}
  allowed_email_domains: [example.com]
  scopes: [openid, profile, email]
  extra_auth_params: { access_type: offline, prompt: consent }
```